Out of habit, a moving company's cost estimator appends "Please continue" after every function result it returns to Claude. That works until one response includes both a call to the company's truck-pricing function and a web search that has not produced a result.

In the Claude API, this response has a client `tool_use` block plus an unresolved `server_tool_use` block, and two rules govern the reply. The user message must contain nothing but the `tool_result` blocks for the client tools, and the request must keep the same `tools` array.

```json
{
  "role": "user",
  "content": [
    {
      "type": "tool_result",
      "tool_use_id": "toolu_01",
      "content": "Truck rental: 3 days available"
    }
  ]
}
```

Text after the results ends the turn early. For a server tool that Claude called directly, the request then fails with a 400 error naming the unresolved tool. Trailing text is correct when the assistant turn called only client tools.